**Can I flip a Claude Code setting from a script, using `-p`? I've only ever thought of `/config` as something you use by hand.**

You can. In Claude Code's non-interactive `-p` mode, `/config` changes a setting when you hand it a `key=value` pair. The key is the setting's name and the value is what you want it set to, joined by an equals sign. To set `verbose` to `true`, for example, pass `/config verbose=true` as the prompt:

```bash
claude -p "/config verbose=true"
```

Command support in `-p` mode isn't identical to an interactive session, and `key=value` is the form `/config` takes there.